A community forum labels its posts by topic in bulk. Most items are a few sentences, but some are enormous exported threads. The developer's spreadsheet applies one rate to everything on Claude Haiku 5.5, and it understates the cost of the long threads.

On the Message Batches API, which processes requests asynchronously at half the standard price, Claude Haiku 5.5 is priced by prompt length. Rates are per MTok (million tokens):

| Model and prompt size | Batch input | Batch output |
| --- | --- | --- |
| Claude Haiku 5.5, up to 100,000 tokens | $0.05 / MTok | $0.25 / MTok |
| Claude Haiku 5.5, over 100,000 tokens | $0.25 / MTok | $1.25 / MTok |
| Claude Haiku 4.5 | $0.50 / MTok | $2.50 / MTok |

The spreadsheet needs two rows for Haiku 5.5, split at 100,000 prompt tokens. Either tier costs less per token than Claude Haiku 4.5.